**A tunnel's name and where it shows up**

A tunnel name is required for every MCP tunnel (research preview on Claude Platform). You type it in the **Create tunnel** dialog box, which opens when you click **New tunnel** on the **MCP tunnels** page of the Claude Console. Afterward it identifies the tunnel in three places: the tunnel list, the tunnel's detail page, and the agent MCP server picker. Clicking the **Create tunnel** button makes the Console provision the tunnel and take you to its detail page.